**Oops, my cleanup job deleted the wrong file from Claude's Files API while a request was still running. Is there a trash folder I can restore from?**

Unfortunately not: deleted files cannot be recovered, so you'll need to upload the original again. Shortly after deletion the file becomes inaccessible through the API, though it may persist in Messages API calls that are already active and in their associated tool uses. The data itself is deleted in accordance with Anthropic's data retention policy.

Otherwise, a file persists until one of two things happens. Either you remove it with `DELETE /v1/files/{file_id}`, or it reaches its `expires_at` timestamp, which has a value only when an expiration was set at upload.